**Worked example: following depreciation and amortization through the initiating-coverage model**

Suppose an analyst opens a model that Claude drafted with the initiating-coverage skill, from the equity-research plugin in Anthropic's financial-services repository, and wants to trace depreciation and amortization (D&A) for the estimate year 2026E. Under Task 2 (Financial Modeling) of the skill, the figure shows up at three steps.

**Step 3, Model Operating Expenses.** This is where the number originates. The workflow tells Claude to tie D&A to the CapEx (capital expenditure) schedule, apply the depreciation rates held in the Assumptions, and calculate an annual amount.

**Step 4, Build Income Statement.** D&A is the fourth item among operating expenses. Above it are Total R&D (research and development), Total S&M (sales and marketing) and Total G&A (general and administrative), each with a percentage-of-revenue row. The four items sum to total operating expenses, which is also stated as a percentage of revenue. That block sits below total revenue, total cost of goods sold (COGS) and gross profit. Reading downward from it, the analyst passes EBITDA (earnings before interest, taxes, depreciation and amortization), EBIT (earnings before interest and taxes), interest expense, interest income, other income/(expense), pre-tax income and income tax before reaching net income. Shares outstanding and earnings per share come last.

**Step 5, Build Cash Flow Statement.** Net income is the first line of operating activities, and D&A returns as the first adjustment under it, ahead of stock-based compensation and other non-cash items. Working capital changes in accounts receivable, inventory, accounts payable and other working capital come after the adjustments, and the block totals to Cash from Operations.